Kwame, a QA engineer, tests tool servers written by three teams in JavaScript, Python and Java, and he keeps a separate launch script for each. He would like one Kotlin chatbot that starts whichever server he names.

In the Model Context Protocol (MCP) "Build an MCP client" tutorial for Kotlin, `suspend fun connectToServer(serverScriptPath: String)` picks the launch command from the file extension:

```kotlin
val command = buildList {
    when (serverScriptPath.substringAfterLast(".")) {
        "js" -> add("node")
        "py" -> add(if (System.getProperty("os.name").lowercase().contains("win")) "python" else "python3")
        "jar" -> addAll(listOf("java", "-jar"))
        else -> throw IllegalArgumentException("Server script must be a .js, .py or .jar file")
    }
    add(serverScriptPath)
}
```

A `.js` file runs with `node`, a `.jar` with `java -jar`, and a `.py` file with `python` on Windows or `python3` elsewhere. Any other extension throws `IllegalArgumentException`. Each server Kwame tests must accept MCP protocol version 2025-11-25, the version this client uses.